**Requirements for deck building in Claude Cowork**

Claude Cowork's workflow for building a deck from connected tools has a short list of required context. It needs Claude Desktop with access to local files and at least one connected source, which can be Slack, Google Drive or email. Claude in Chrome is also required when the prompt asks Claude to check live dashboards. The previous quarter's board deck is optional context, useful for continuity and comparison.